Long work and variance can both produce a few Claude API tasks that take far more time than the rest, and they call for different treatment. If the slow tasks are doing long work, use limits and signals, accepting that an answer is lost whenever a stop fires. If the cause is variance, a second attempt can be made at a deadline, and every task that reaches the deadline then carries that attempt's cost. That second approach is the hedged request.